A data scientist starts several cloud sessions a day and has been setting the same automatic compaction size in each one. She also drives a session on her office computer from the browser and wants to turn on faster replies there.

Claude Code 2.1.345 addressed both wishes.

In Claude Code on the web, the size set with `/autocompact` is now saved for most later cloud sessions on the same model. She sets it once and most of her later sessions on that model keep it. In a terminal or VS Code, this needs v2.1.340 or later.

For Remote Control, the release added the Fast mode switch to the model menu at claude.ai/code. The switch shows in sessions where fast mode is available, and it requires Claude Code v2.1.340 or later.